Claude Opus 5.6 costs less per token than Claude Opus 5, Claude Opus 4.8 and Claude Opus 4.7. Messages API code moving from any of the three meets several changes, including these: thinking is always on and can't be disabled, a tool call can't be forced, and the default effort level is lower than on the earlier model.